**`DISABLE_AUTOUPDATER` in the Agent Proxy pod**

`DISABLE_AUTOUPDATER` is an environment variable that turns off Claude Code's auto-update. The Kubernetes pod for the self-hosted Agent Proxy (public beta) requires auto-update to be off, and setting this variable in the container's environment is one of two ways to meet that requirement. The other way is the settings file in the image for the proxy's user. The example Dockerfile for the proxy takes the variable route:

```dockerfile
ENV DISABLE_AUTOUPDATER=1
```